Collaborative planning carried out across an entire team, with the results passed on to Claude Code, is one topic of a Code w/ Claude 2026 session. The same session also covers agent orchestration. Anyone looking for it by name will find it under the title "Measure twice, cut once: Closing the gap between AI intent and execution".